**I like keeping services separate. Should the HTTP listener for my Claude Code webhook channel be its own process?**

Keep it in the same process as the MCP server. A webhook channel is an MCP server that accepts HTTP POSTs on a local port and pushes them into a Claude Code session. To forward a request, the listener calls `mcp.notification()` on `mcp`, the server instance connected to Claude Code over stdio. The listener needs access to that instance, which is why the two run together.

You can still organize the code. A larger project can split the listener and the server setup into separate modules within that one process. Channels are in research preview, and Team and Enterprise organizations must explicitly enable them.